What changed, how it scored on held-out cases (interval included), how it scored on the train split, and where it stands on guardrails and cost: these are the facts reported for every version of a Claude app tried in an eval hillclimb. The change takes a single line, and the guardrail and cost columns come from the hillclimb status table. Together they form a variant row on an extra results page built in addition to `report.html`, with a mark on the best variant.